A consultant named Aisha writes admin tooling for three clients and wants to reuse one script that checks whether staff are barred from requesting a given connector. One client uses Claude Enterprise, another has a Claude Platform (Claude Console) organization, and the third uses Claude Enterprise with HIPAA readiness enabled.

Her script relies on the Get Connector Request Block endpoint, which retrieves the block that stops members from asking for one directory connector. That endpoint is part of the Connectors API, which is in beta and available to Claude Enterprise organizations only. It is not available to Claude Platform (Claude Console) organizations, or to organizations with HIPAA readiness enabled. Only her first client qualifies. For that client she calls `GET /v1/organizations/connector_request_blocks/{directory_connector_id}` with the header `anthropic-beta: ce-connectors-2026-09-16`.